Priya is building an internal tool that manages her hotel chain's lobbies and staff rooms, which are registered in Zoom Phone as common areas. Before writing code, she wants to know how the permission strings for those API calls are laid out.

The partner-built Zoom plugin in the anthropics/knowledge-work-plugins repository answers this in `skills/oauth/references/granular-scopes.md`. That file maps Zoom API endpoints to granular OAuth scopes, the permission strings an app requests. In its Common Areas table for Zoom Phone, every endpoint appears twice: once with a scope ending in `:admin` and once with a scope ending in `:master`. "Add a common area" shows the pattern:

```
phone:write:common_area:admin
phone:write:common_area:master
```

The same pairing holds for every Common Areas endpoint, from listing and updating to deleting, so Priya can expect two variants for each call she plans.